**Q: I want OneNote in our built-in Microsoft 365 connector. Can I add the permissions to `scope` today while the Claude Desktop rollout is still in progress?**

Wait until the rollout finishes. Claude Desktop v19.9903.0 (2026-12-10) added three things to the built-in Microsoft 365 connector in third-party (3P) deployments: OneNote, sharing links, and contact details in people search. Each is available where the connector's `scope` setting allows it. The release came with a rule about order: add new permissions to `scope` only once every computer has this version. Confirm that all of your computers have reached v19.9903.0, and then extend `scope` with the permissions for OneNote and for any of the other two features that you want.